An engineer at a video game studio noticed that a clearance grant request for the team's test workspace had disappeared, and nobody on the team remembered taking it down. He wanted to know when it went away and who was behind it.

Removals of this kind show up in the activity feed of the Claude Compliance API, served at `GET /v1/compliance/activities`. The activity type to look for is `platform_clearance_workspace_grant_request_cleared`, which marks a workspace's clearance grant request being removed.

```
GET /v1/compliance/activities?activity_types[]=platform_clearance_workspace_grant_request_cleared
```

To find the right entry, he matches `workspace_id`, the workspace's tagged ID, against his test workspace and reads `grant_type` to confirm which clearance grant type was withdrawn. The `actor` field then identifies who acted, and `created_at`, when present, gives the time.